**Running each managed-agent session in its own Modal Sandbox**

A developer who wants Anthropic managed-agent sessions to execute on Modal, one Sandbox per session and launched by a webhook, needs code in two places: something to receive the webhook, and something to run inside the Sandbox. Anthropic's `anthropics/claude-quickstarts` repository supplies one file for each job. The receiving side is a Modal app named `modal_sandbox_webhook.py`, and the in-Sandbox side is `sandbox_runner.py`. Together they form the Modal demo under `managed-agents/self-hosted-sandboxes/modal/`.